**What's the expected routine when changing the CDK code in riv2025-long-horizon-coding-agent-demo?**

Five steps appear under "Contributing" in the infrastructure README of this Anthropic repository. Start by compiling the TypeScript and previewing what would change:

```bash
npm run build
cdk diff
```

Next, test in the dev environment first. Then document any new resources and outputs, and finish by updating the cost estimates, which the README keeps as monthly tables for the default and optimized configurations. One caveat applies: the repository was built for the AWS re:Invent 2025 demo and is archived, so pull requests will not be reviewed and no further updates, bug fixes or security patches will be made.